Claude Motion animations can be exported to Runway, a creative AI platform for generating and editing video, images and audio. Once an animation is in Runway, the user can add generated footage, voiceover and music. Runway's Claude Marketplace listing describes this path with the phrase "Finish what you start in Claude."